The first owners of a Claude parent organization are the people who were proposed during setup and remain eligible when it finishes. Admins come later, added by owners on the Admin roles page. The names come from whoever starts setup, whose start approves for the organizations they administer, and from nominations by eligible admins of the other child organizations. Once the final child organization signs off, the change is complete and irreversible. This approval flow is how a company enrolls in Claude centralized management, available in beta on Enterprise plans.